**The `WebFetch(domain:claude.ai)` rule and Claude Code artifact reads**

`WebFetch(domain:claude.ai)` is a Claude Code permission rule that restricts reads of artifacts, the live pages Claude Code publishes to claude.ai. Add it to `deny` or to `ask`:

```text
WebFetch(domain:claude.ai)
```

This is different from adding `Artifact` to `permissions.deny`, which turns artifacts off for your sessions. Use the `WebFetch` rule when you want to restrict reads instead.